**Incident review: the nightly summary job lost access to Claude**

**What happened.** A nightly .NET job that uses the Anthropic C# SDK was moved to a new host. From then on, every call to the Claude API came back with a 401 error.

**How the job was configured.** It built its client with no arguments:

```csharp
using Anthropic;

AnthropicClient client = new();
```

Written this way, `AnthropicClient` is configured from three environment variables: `ANTHROPIC_API_KEY`, `ANTHROPIC_AUTH_TOKEN` and `ANTHROPIC_BASE_URL`. The SDK also accepts options set by hand as properties, or a mix of properties and variables, but this job set no properties.

**Cause.** The old host supplied an access token through `ANTHROPIC_AUTH_TOKEN`. That variable corresponds to the `AuthToken` property, which holds an access token such as one issued by Workload Identity Federation and has no default value. The new host defined no credential variable, had no CLI sign-in and had no federation set up. A client without any credential gets a 401 from the API.

**Why testing missed it.** The engineer's laptop had no credential variables either, yet the job worked there. The client can find a credential from a CLI sign-in or from Workload Identity Federation, so `ApiKey` and `AuthToken` don't have to be set, and the laptop was signed in. When more than one source exists, the SDK's credential precedence decides which one is used.

**Fix.** The team supplied the access token on the new host through `ANTHROPIC_AUTH_TOKEN`.

**Alternative considered.** One proposal was to switch to a service account key scoped to the organization. A personal or service account key with that scope needs the workspace ID in the `anthropic-workspace-id` request header, which the C# SDK supports with a per-request option. The team postponed that change.